Each night a translation bureau's scheduled agent works through a queue of subtitle files, and the developer has been tallying costs by hand to catch runaway runs.

Claude Managed Agents (beta) can enforce the ceiling itself. A session budget is a cap on spend, measured at public list prices. For scheduled work, a deployment budget puts that same cap on every session the deployment starts, so each nightly run has its own limit.

When a session reaches the cap, it pauses, and so does each of its threads. The cap is not an exact stopping point, however. Requests already underway can finish, and the tool calls from those requests still execute, which means the final spend can land above the cap. The bureau should allow for that overshoot when it chooses the number.